`error.details.error_code` is the response-body field that holds an endpoint-specific error code from the Claude API's beta Approve Spend Limit Increase Request endpoint (`POST /v1/organizations/spend_limit_increase_requests/{spend_limit_increase_request_id}/approve`), which approves a member's pending request for a higher spend limit. The path is nested: `error_code` sits inside `details`, which sits inside `error`. The value listed for this endpoint is `sandbox_egress_restricted`, which comes with HTTP status 403.